**Q: Our team has Claude in Slack, and I'm curious how much usage comes from people asking it things versus stuff it does on its own. Is there a breakdown?**

Add `group_by[]=claude_tag_category` to the Claude API's beta endpoint `GET /v1/organizations/analytics/usage`. Claude Tag is the Claude product in Slack, and this dimension gives its spend category:

- `engaged`: a person addressed Claude in a channel or thread.
- `proactive`: Claude responded without being addressed.
- `scheduled`: a scheduled routine ran.
- `monitoring`: Claude was watching a channel it was asked to monitor.
- `dm`: direct messages with Claude.

Usage that is not Claude Tag has a null category. New categories may be added over time, so code that parses the field should tolerate values beyond these five.